Either a human or a piece of application logic can answer when a Claude Managed Agents (beta) tool call waits for permission. A developer using the Anthropic Rust SDK chooses which, and puts the choice in a self-written function that sees the tool's name and input. A rule-based version might permit one known tool and refuse the rest; `lookup_order` here is an example name. If no one is watching the run the answer is to deny, and blanket approval is never appropriate. The function is called `approve`:

```rust
fn approve(name: &str, input: &serde_json::Value) -> bool {
    name == "lookup_order" && input.is_object()
}
```